**Four keys that user settings or `--settings` can tighten over managed values**

`permissions.denyInsteadOfPrompting`, `sandbox.network.strictAllowlist` and `autoMode.classifyAllShell` share one exception in Claude Code: a `true` from `~/.claude/settings.json` or the `--settings` flag is honored even when a managed source sets `false`. For `permissions.denyInsteadOfPrompting`, this requires v2.1.319 or later. `sandbox.filesystem.disabled` runs the opposite way, since its restrictive value is `false`. From those same two sources, and on v2.1.359 or later, that `false` is honored over a managed `true`. Managed sources are the settings that your organization deploys.